A school office manager learns that the parents' evening has moved from Tuesday to Thursday. In her old shared notes, both dates would end up sitting side by side and someone would quote the wrong one. She wants the team's AI memory to hold just the current date.

In the Dazzer plugin from the Claude plugin marketplace, the saving-and-correcting skill describes how a record is saved and changed. It calls for one live answer per claim and for a correction that replaces rather than duplicates, so Thursday would take the place of Tuesday instead of joining it. The skill also describes subjects that only gather. Under the same skill, every fact carries a quoted source and its connections, so the record of the new date comes with the words it was taken from.